**Q: I'm new to this. When Claude calls the batch tool, what input will my code actually receive, and which parts are optional?**

None of the fields are optional. In the `batch_tool` specification from the Claude Academy course "Claude with Amazon Bedrock", the input is an object with one required property, `invocations`, which is an array of the tool calls to run. Every item in that array has two required string fields:

- `name`: the tool to invoke
- `arguments`: that tool's arguments, encoded as a JSON string

The schema enforces this in two places, with `"required": ["invocations"]` on the top-level object and `"required": ["name", "arguments"]` on each item. A Python handler reads them as `tool_input["invocations"]`, then `invocation["name"]` and `invocation["arguments"]` for each entry.